**Questions and Answers: What `/matter-intake` Leaves Behind**

These questions concern the lasting record made by the `/matter-intake` skill in the litigation-legal plugin of Anthropic's claude-for-legal repository.

**Where does the record live?**
It lives under `~/.claude/plugins/config/claude-for-legal/litigation-legal/matters/`. Each matter has a folder named by its slug, an identifier built from the matter name in lowercase with hyphens and the year. That folder holds `matter.md` and `history.md`, while a structured row is appended to the shared `_log.yaml`. The skill has Claude ask the user, "Here's the row I'll write — any edits?"

**Why are there three outputs?**
Each has its own job. Uniform log rows keep the portfolio comparable and let the status skill roll up. The full narrative intake in `matter.md` covers what a row can't. The `history.md` file opens with the intake as its first entry and becomes the event record.

**Does the recorded party role affect later work?**
Yes, it drives downstream skills. Defense-posture matters have risk triage directed to exposure, reserves and insurance tender, whereas plaintiff-posture matters have it directed to case value and contingency economics.

**What remains if the user bypassed the conflicts check?**
A bypass, allowed only with the user's explicit acknowledgment, leaves `conflicts.status: not-run` in place and adds a `conflicts.override` block with `by`, `date` and `rationale`. This is a permanent record that does not auto-expire, and it appears in each `/portfolio-status`, `/matter` briefing and `/matter-update`.

**Can the skill delete that override?**
No. Only an explicit user edit to `_log.yaml`, made after conflicts are actually cleared, removes it.